**Q: I'm adding our AWS account to the EFS application and it wants to know who uses it. Can I guess now and fix it later?**

Guessing is a bad idea here. When you link a cloud account in the Enterprise Frontier Safeguards (EFS, in beta) application that you started from a vendor's link, Anthropic's Verification Portal can ask whether the account is for internal use or customer use. Changing that answer later can take a support request, so it may not be a setting you can flip yourself.

Find out how the account is really used before answering, and check the setup guide's definitions of internal use and customer use. Keep in mind that, through a vendor, approval covers only your company's internal use, and the application asks you to confirm that.